**In the Cookbook's evaluator-optimizer recipe, does the first attempt use a different function from the retries?**

No, one Python function handles both. In the Claude Cookbook recipe (December 2024), where one LLM call generates and another evaluates, `generate` takes an optional `context` string that defaults to empty. When context is present, it goes between the prompt and the task. When it's empty, it is left out. With the print statements removed, the function is:

```python
def generate(prompt: str, task: str, context: str = "") -> tuple[str, str]:
    full_prompt = f"{prompt}\n{context}\nTask: {task}" if context else f"{prompt}\nTask: {task}"
    response = llm_call(full_prompt)
    thoughts = extract_xml(response, "thoughts")
    result = extract_xml(response, "response")
    return thoughts, result
```

`llm_call` sends the prompt to the model, and `extract_xml` reads a named tag. The returned pair `(thoughts, result)` comes from the `<thoughts>` and `<response>` tags.